**Stopping sessions from using a key after the program has moved**

Relocating a program to your machine, CI, or your servers is only part of the job when its Claude API calls were blocked in Claude Code cloud sessions. Sessions also need to lose the credential. Check the repositories and `.env` files they work with, then the prompts of any cloud scheduled tasks, then the environment's setup script and variables, where an Owner makes the edit if the environment is shared. Delete the Claude Console API key wherever it turns up.